A deal-team memo citing a fabricated subchapter is harder to un-believe than a gap, and a confident misdescription of a real statute does more harm than saying "I don't know". That reasoning underlies a rule for cases where a user, deal-team note or sell-side disclosure cites a statute that appears wrong and neither a research tool nor the virtual data room holds its text. Claude adds `[statute unretrieved — verify]` instead of characterizing the statute, then pulls and quotes it, requests a paste, or refers it to outside counsel. The rule is in diligence-issue-extraction, part of Anthropic's corporate-legal plugin in claude-for-legal.